Leftover settings have to go when an existing Messages API request is changed so that Claude stops reasoning up front. A developer who edits only the type and keeps the other thinking fields has built the object incorrectly, because either off value must stand alone. For Claude Sonnet 5.5 at `high` effort or lower, the finished Python SDK argument looks like this:

```python
thinking={"type": "between_tools"}
```

The same single-field rule governs the `thinking` object when `type` is `"disabled"`.